**`ReadResourceResultResponse` in MCP**

`ReadResourceResultResponse` is the successful response a server returns for a `resources/read` request, the call that reads a specific resource URI, in the Model Context Protocol (MCP) 2026-07-28 schema. It has three required fields: `jsonrpc`, `id` and `result`. The `result` takes one of two types, either `InputRequiredResult` or `ReadResourceResult`.

```ts
interface ReadResourceResultResponse {
  jsonrpc: "2.0";
  id: RequestId;
  result: InputRequiredResult | ReadResourceResult;
}
```